# Glossary: Names a Newcomer Meets When Prompting Claude

**First draft prompt.** The initial prompt that a developer intends to improve. Anthropic's prompt engineering guide for Claude takes for granted that one exists, alongside success criteria and ways to test against them.

**Metaprompt recipe.** A Claude Cookbook recipe that generates a prompt. It serves the developer who has no first draft yet.

**Prompt generator notebook.** The notebook that holds the metaprompt recipe. It lives in the `anthropics/claude-cookbooks` repository on GitHub, on the `main` branch, at the path `misc/metaprompt.ipynb`. This address opens it in Google Colab:

```
https://colab.research.google.com/github/anthropics/claude-cookbooks/blob/main/misc/metaprompt.ipynb
```

**Prompting best practices.** Anthropic's living reference for prompting Claude, and the recommended place to begin. Every prompting technique is covered there, including clarity, examples, XML structuring, role prompting, thinking and prompt chaining.

**GitHub prompting tutorial.** One of two interactive tutorials that hands-on learners can start with instead of reading. It teaches prompt engineering fundamentals through many examples. Because it was written for Claude 3 models, "Prompting best practices" takes precedence wherever the two disagree.

**Google Sheets prompting tutorial.** The second interactive option, a lighter-weight version of the prompt engineering tutorial delivered as an interactive spreadsheet:

```
https://docs.google.com/spreadsheets/d/19jzLgRruG9kjUQNKtCg1ZjdD6l6weA6qRXG5zLIAhC8
```